A private equity associate is wondering whether the commercial landscaping business is still made up of many small operators or already dominated by a few, and how hard it would be for a newcomer to break in. Those questions match the industry structure part of the `sector-overview` skill in Anthropic's anthropics/financial-services repository. The skill looks at four things. First, it considers whether the sector is fragmented or consolidated, measured by top 5 market share. Second, it draws a value chain map that shows where value accrues. Third, it identifies business model types: subscription, transaction, licensing and services. Fourth, it assesses barriers to entry, listed as capital, regulatory, technical and network effects. The top 5 share figure addresses his first question, and the review of barriers addresses his second.